**When Anthropic reads the JWT from my pod, how does it tell which Kubernetes workload is calling? Pod name, node, something else?**

The token identifies the namespace and the Kubernetes service account. For Claude API Workload Identity Federation, a pod presents a projected service account token, and its `sub` claim always follows this form:

```
system:serviceaccount:<namespace>:<service-account>
```

Take a pod running as service account `inference-worker` in the namespace `inference`, with the token projected for the audience `https://api.anthropic.com`. Its token carries these claims:

```
sub: "system:serviceaccount:inference:inference-worker"
aud: ["https://api.anthropic.com"]
```

The `aud` value is an array holding the audience set on the projection. A federation rule on Anthropic's side matches against both `sub` and the audience.